**Q: Haiku 5.5 in Claude Code via Bedrock: available?**

Yes, from version 2.1.339. Released December 7, 2026, Claude Code 2.1.339 added Haiku 5.5 to the `/model` command on three providers: Bedrock, Vertex and Foundry. Run `/model` in your session to choose it. If Haiku 5.5 doesn't appear there, check whether your installation is older than 2.1.339 by running this in your terminal:

```
claude --version
```